**The `auto` policy as a dict, object literal or hash**

The `auto` permission policy of Claude Managed Agents, which has the server evaluate each tool call, is written as untyped data in three SDKs: a dict in Python, an object literal in TypeScript and a hash in Ruby. The shape is `{"type": "auto"}`, matching the JSON. Python and TypeScript type-check that value only from the release that adds it, while the wire API accepts it regardless. In Python:

```python
toolset = {
    "type": "agent_toolset_20260401",
    "default_config": {"permission_policy": {"type": "auto"}},
    "configs": [
        {"name": "web_fetch", "enabled": False},
        {"name": "web_search", "enabled": False},
    ],
}
```